Someone running DeepSearchQA questions through the Claude Cookbook's agentic search harness on the Messages API may see no compaction at all. That is expected for most questions, since they complete well below 1M tokens without setting off the server-side summarization step. The harness still includes the beta compaction feature, and it pairs it with a total budget of 3M tokens so that compaction has a real role. Those settings are the BrowseComp configuration.